Handing in a StockPilot workshop solution follows a fixed order of five steps, and the conversation comes before any git work. Claude first asks how the workshop went for the attendee and then displays the changes being submitted. Committing and pushing come third, opening a pull request whose body contains the feedback comes fourth, and a confirmation ends the sequence. That order is defined by the `submit-solution` skill in the anthropics/cwc-workshops repository.